The fifth ground rule of `/claude-api latency-optimize`, the claude-api skill's workflow for shortening waits, concerns Claude API facts that can change. Availability, parameters, headers, limits and prices must come from a documentation page fetched in the current session. Memory is not an acceptable origin for them, and neither is the workflow's own static guidance. When a fetched page and that guidance disagree, the fetched page wins.